A screenwriting app written in PHP uploads draft scenes for Claude to critique, each with a one-hour lifetime. The developer is writing help text and is tempted to say that every draft is erased exactly one hour after upload.

The setting doesn't support that promise. In the Claude Files API, `expiresInSeconds` on `$client->files->upload()` in the Anthropic PHP SDK (0.43.0 or later, no beta header) sets when a file expires, and a message that references the file after that point fails. Expiry, however, is not a guaranteed-deletion control.

```php
use Anthropic\Core\FileParam;

$draft = $client->files->upload(
    file: FileParam::fromString($content, 'scene.txt', contentType: 'text/plain'),
    expiresInSeconds: 3600,
);
```

With this code, the developer can accurately say that messages referencing the uploaded draft fail after an hour. The help text should leave out any guarantee of deletion based on expiry alone.